`claude-haiku-5-5` and `claude-haiku-4-5-20251001` are the two Claude Haiku models with Active status, meaning that Anthropic fully supports and recommends them. The tentative retirement date for `claude-haiku-5-5` is not sooner than October 7, 2027. For `claude-haiku-4-5-20251001` it is not sooner than October 15, 2026. Both dates apply to Anthropic-operated platforms, such as the Claude API.